The `anthropic_actor` type in the Claude Compliance API Activity Feed marks Anthropic acting on the organization, for example through internal tooling, and its `email_address` is always `null`. A separate type, `system_actor`, marks automated background processing done without a user or customer credential, and carries a nullable `service` name. These two do not capture everything that originates at Anthropic. A process run on a user's behalf can be labeled `user_actor` for that user, so that label is not proof that the signed-in claude.ai or Claude Console user acted.